**What the thinking-block prefix check ignores**

On the Claude API, models with preserved thinking, such as Claude Opus 5.6 and Claude Sonnet 5.5, run a prefix check on each request that sends thinking blocks back. A block's prefix is the content that came before it: `system`, `tools`, and every earlier message. The check fails when that content changed after Claude produced the block.

Because the comparison covers only those three things, several kinds of difference between two requests in a conversation are harmless.

Request parameters fall outside it. An application can change `model`, `effort`, `max_tokens`, `tool_choice`, `metadata`, `thinking.display`, or another parameter between turns, and the prefix check doesn't treat that as a change.

Serialization falls outside it too. The API parses the JSON and compares the result, not the text that was sent. A history that was stored with one formatting and re-serialized with another, or whose object keys come out in a new order, still matches.

Prompt caching markers are ignored. A `cache_control` marker tells the API where to cache, and Claude never reads it as content, so moving one to a later message doesn't invalidate thinking.

Deferred tools are the conditional case. A tool defined with `defer_loading: true` stays out of Claude's context until something refers to it. As long as nothing has referred to it, it doesn't count as a change.

Content that Claude does read is held to a strict standard by comparison. One altered word in a tool description is enough to count as a change.